An amateur observatory's Python script lets Claude plan the night by calling a tool that points the telescope. If the mount reports a fault, the script must quit.

With the Python SDK's tool runner (beta), which executes tool calls in a loop, `runner.generate_tool_call_response()` exposes the results before they go to Claude. The return value is a dict shaped `{"role": "user", "content": [...]}`, and a failed tool shows up as a block whose `is_error` is set.

```python
for message in runner:
    tool_response = None
    if message.stop_reason == "tool_use":
        tool_response = runner.generate_tool_call_response()

    if tool_response is not None:
        for block in tool_response["content"]:
            if block.get("is_error"):
                raise RuntimeError(f"Tool failed: {json.dumps(block['content'])}")
```

`runner` comes from `client.beta.messages.tool_runner(...)`. The `tool_response is not None` check has to come first, since turns without a tool call leave the variable as `None`. The `RuntimeError` stops the loop and reports the block's content.